**The marketing-monday Skill: An Overview**

Anthropic's Small Business plugin, published in the anthropics/knowledge-work-plugins GitHub repository, includes a skill named marketing-monday. A skill here is a written workflow that Claude follows for a business owner. This one delivers a weekly growth briefing on one merged page that covers whether the growth engine is working, what customers are saying in public and private, what competitors actually changed, and the three growth actions worth taking this week.

The skill's description calls it the growth twin of the Monday brief. It chains two other skills, `growth-pulse` for growth performance and `review-reputation` for customer feedback, and then adds a web-native competitor scan. All three parts feed a single brief; the instructions say "this is not three reports stapled together."

Claude is told to reach for marketing-monday when the owner asks how the business is growing rather than how it is paying its bills. Typical requests include "how's marketing doing," "give me my Monday growth brief," and "set up a weekly marketing update." The skill offers once to run on a weekly cadence and sets that up on a yes.

The finished page has five parts:

1. **Headline**: the one thing that matters this week, in a sentence.
2. **How growth performed**: the numbers, each with its comparison.
3. **What customers said**: themes with verbatim quotes.
4. **What changed around you**: competitor moves, observed and dated.
5. **Do these three things this week**: the ranked actions.